**Q: I assume I need to export our donor database and upload it before Claude can build a gift pyramid for our campaign. What format does it want?**

No export is required, and there is nothing to upload. In the Claude app, a goal number is enough for Claude to draw the shape of a gift pyramid, the tiered breakdown of gifts a fundraising campaign needs from the lead gift down. Put the numbers straight into your prompt, for example: "We're thinking about a $2M capital campaign. Show me what the gift pyramid needs to look like." Claude fills in the tiers and prospect counts from standard campaign math. Those prospect ratios are sector rules of thumb, so your own close rate could be better or worse.